**Wording for computer use actions I never ran?**

Batch of four from `computer_toolset_20260801`, Claude API. Second one failed. What text goes on three and four?

Both get the halt text, flagged as errors. A batch is a set of computer actions that Claude returns in one turn; once one fails, the later `tool_use` blocks aren't executed, yet each is answered with its own `tool_result`:

```json
{
  "type": "tool_result",
  "tool_use_id": "toolu_01Sb4g7TkY9wLu3pX6zM8eQc",
  "toolset_name": "computer",
  "content": "Not executed: an earlier computer action in this turn failed.",
  "is_error": true
}
```

Use each skipped block's own `id` as `tool_use_id`. In your case the first call gets its normal result, the second gets `is_error: true` with a description of the real problem, and the last two get the halt text.